Who pays for the AI, and at what price? A sports-club membership platform hears this from treasurers and worries that they might connect its match-report writer without grasping that the bill comes to the club.

The approval flow for Linked billing covers that point. Linked billing is a beta feature on the Claude API that lets a customer link its Claude organization to a developer's app. One of the screens on Anthropic's approval page is called **How it works**. It tells the person that their organization pays for this usage at its own rates, and the person clicks **Continue** to move on. The platform's help text can repeat the same message for treasurers: the club's Claude organization is charged for the app's usage, at that organization's rates.